**Per-message effort example: plan at `high`, summarize at `low` (Python)**

Per-message effort (Claude API, beta, select models) suits a routine follow-up after a planning turn. This Python SDK call keeps the top-level value at `high`, and the effort message between the last `assistant` turn and the new `user` turn drops the summary to `low`.

```python
client = anthropic.Anthropic()

response = client.beta.messages.create(
    model="claude-sonnet-5-6",
    max_tokens=4096,
    output_config={"effort": "high"},
    messages=[
        {"role": "user", "content": "Plan a logging refactor in three steps."},
        {"role": "assistant", "content": "1. Audit log calls. 2. Add a shared logger. 3. Migrate each module."},
        {"role": "system", "content": [], "output_config": {"effort": "low"}},
        {"role": "user", "content": "Give me the plan in one sentence."},
    ],
    betas=["mid-conversation-output-config-2026-07-01"],
)
```